**Q: New to this. Does every listener in the Claude Agent SDK email agent demo need to call Claude? I just want an alert when a shipping email comes in.**

A listener can work without a model call, and the Package Tracking Watcher example does exactly what you describe. It sits at `agent/custom_scripts/listeners/package-tracking.ts`. Listeners are TypeScript scripts that run when an event fires, and this one reacts to incoming mail:

```typescript
export const config: ListenerConfig = {
  id: "package_tracking",
  name: "Package Tracking Watcher",
  description: "Alerts when package tracking emails arrive",
  enabled: true,
  event: "email_received"
};
```

Its handler relies on string matching against the sender and subject, plus regular expressions for tracking numbers in the body. It never calls `context.callAgent`, the method that sends a prompt to Claude, and it alerts you through `context.notify`.